**Q: My understanding is that the Roam Research connector is read-only, so Claude can find my notes but can't change anything. Have I got that right?**

No, the Roam Research connector also gives Claude the ability to write. Claude can create and edit pages, blocks and daily-note entries, add comments, and reorganize blocks in a graph. For encrypted graphs, the connector's listing in the Claude marketplace says that Claude can append or capture information to them. You do choose the access level for each graph that you connect, so you set how much access Claude has in a particular Roam graph.